**New to this. What information do I have to supply to remove a user from an RBAC group in the Claude API? Names or IDs?**

You supply two IDs, and both go in the URL path of the beta Remove RBAC Group Member endpoint as strings:

- `rbac_group_id` is the ID of the RBAC (role-based access control) Group.
- `user_id` is the ID of the User being removed.

They fill the placeholders in `DELETE /v1/organizations/rbac_groups/{rbac_group_id}/members/{user_id}`. A group ID looks like `rbac_group_012rppKaSVsmTo6NqRDXQXNF`, and a user ID looks like `user_01WxYzAbCdEfGhJkMnPqRsTu`. Keep in mind that only Claude Enterprise organizations can use the RBAC Groups API, and that groups with source type `"scim"` (provisioned by an identity provider) can't be changed this way.